**Q: `/code-review` links: I assume Claude has to write out the whole commit sha, and `$(git rev-parse HEAD)` in the URL won't do. Right?**

Right. The `/code-review` command of the code-review plugin (anthropics/claude-plugins-official) requires the full git sha, the complete commit identifier, in any code link placed in an inline comment. It names this pattern as one that will not work:

```
https://github.com/owner/repo/blob/$(git rev-parse HEAD)/foo/bar
```

The reason given is that the comment is rendered directly in Markdown, so the link has to contain the sha itself instead of a shell command meant to produce it. A link that meets the requirement has the sha spelled out in full, as in the command's own example:

```
https://github.com/anthropics/claude-code/blob/c21d3c10bc8e898b7ac1a2d745bdc9bc4e423afe/package.json#L10-L15
```